Agent config, environment config and session are the three objects of Claude Managed Agents, Anthropic's hosted agent service. The agent config holds tools, skills, model and system prompt, and it is both reusable and versioned. The environment config describes the sandbox and can be reused across agents. The session is a single run. A developer supplies the two configs, and each time the agent is run, that run is a session.